A build engineer finds that a broken step in her Linux pipeline was recorded as a success. The step ran under Anthropic Sandbox Runtime (srt), which wraps commands in filesystem and network limits; the network was restricted and the shell setting `binShell` was zsh. Up to srt v0.0.77, a failing command could report exit status 0 in that combination. The wrapper's cleanup trap ended with a bare `exit`, and zsh resolves that to the status of the trap's last command, not the wrapped command's.

From the first release after v0.0.77, a wrap that restricts the network reports the wrapped command's own exit status when `binShell` is zsh, so upgrading past that version fixes her case. The default shell, bash, was not affected, and neither was dash.